Claude Security connects to other software in two ways, as Anthropic described in its October 21, 2026 beta announcement. Its findings, the issues that its scans report, reach a team's own tools through an API. Claude Security is also available as an MCP connector in two places: claude.ai and Claude Code.